**Tag key names must match exactly**

Letter case matters when naming tag keys in a call that updates a Claude project's tags. If the organization defined a tag key whose `key` is `foo`, then sending `Foo` in the `tags` map doesn't match it. Each name has to equal one of the organization's tag keys character for character. When one doesn't, the Update Project Tags endpoint of the beta Admin API (eligible Claude Enterprise organizations) answers with HTTP status 400 and the error code `unknown_tag_key`.